**Q: My understanding is that Notion had to talk its customers into wanting agents inside the workspace. Correct?**

By Notion's account, the demand came from customers. Eric Liu, Product Manager at Notion, said in Anthropic's case study: "We saw that customers were willing to jump through hoops to have a native experience of agents within Notion, and Claude was the one people wanted most." The case study describes those hoops. After a demo of agents working on a kanban board went viral, customers started building their own integrations, combining webhooks and custom servers to get Claude running inside Notion. The claim that Claude was the most wanted agent is Liu's observation. Notion then used Claude Managed Agents to offer that experience natively.